**Claude API: which calls create a federation issuer and show all existing ones?**

Both operations use one path in the Organization endpoints, and the HTTP method decides which runs:

```
POST /v1/organizations/federation_issuers
GET  /v1/organizations/federation_issuers
```

`POST` is Create Federation Issuer, and `GET` is List Federation Issuers. Authenticate either request with an OAuth access token that has the `org:admin` scope, because an Admin API key is not accepted for creating or for listing. You can get the token with `ant auth login --scope org:admin` or from a workload identity federation rule.